**Q: I saw a Pulumi plugin in the Claude plugin marketplace. What is it actually for?**

The Pulumi plugin, listed in the Claude plugin marketplace, is for building cloud infrastructure with Pulumi. Its listing names four areas that its skills cover. The first is writing infrastructure as code, which means defining cloud resources in program files. The second is troubleshooting deployments, and the third is managing secrets. The fourth is migration to Pulumi from other tools, and the listing names four starting points: Terraform, CloudFormation, AWS CDK and Azure ARM (Azure Resource Manager). The plugin therefore applies both to someone writing new Pulumi programs and to someone moving existing infrastructure definitions over from one of those tools.